**My Managed Agents session is already running and I forgot to give it one of my files. Do I have to create a new session? I'm on PHP.**

No. The Claude PHP SDK can attach an additional file to a Managed Agents session while it is open. Call `add` on the session's resources, with the session ID first, then `type: 'file'` and the ID of a file you have uploaded:

```php
$resource = $client->beta->sessions->resources->add(
    $session->id,
    type: 'file',
    fileID: $file->id,
);
echo "{$resource->id}\n"; // "sesrsc_01ABC..."
```

What comes back is a resource object with an ID of its own, in the form `sesrsc_01ABC...`. Hold on to that value, because detaching the file later takes the resource ID. Note that the method sits under the SDK's `beta` namespace.